When a Claude user returns to an MCP connector's product and signs in with their Claude account again, the product needs a stable value to recognize them. In the signing in with Claude beta, that value arrives in the ID token from `auth.claude.com`, which carries the details that the person approved. The identifier doesn't change between sign-ins made through the same OAuth app, so it is the right value for looking up the person's account. The claim that holds this user identifier is named `sub`.